An old tutorial showed Wen how an app could obtain its own OAuth client ID automatically from each authorization server, with no user interaction. Wen is starting a new Model Context Protocol (MCP) client for a recipe-planning service and wonders whether to build on that approach.

The tutorial describes Dynamic Client Registration (RFC 7591). In MCP authorization it is meant for backwards compatibility or specific requirements, and it is deprecated as of protocol version `2026-07-28`. It stays in the specification for at least twelve months after that revision's release before it becomes eligible for removal.

New implementations should use Client ID Metadata Documents instead, where the client ID is an HTTPS URL pointing to a JSON document of client metadata. Wen builds on that, and may keep Dynamic Client Registration as a fallback for authorization servers that do not support Client ID Metadata Documents.